The origin of a file ID, not its prefix, decides which Compliance API endpoint a Claude Enterprise reviewer calls. A message's `generated_files` array can hold both `claude_gen_file_01TbR8wAcCeFhJkLnPqStUvX` and `claude_file_01Qm7RzKdTgWnYbVx3HcLpE5`, and either one goes to Download a Claude-generated file for content or Get generated-file metadata for metadata. If the ID was in `files` or belongs to a `project_file` attachment, use Download file content or Get file metadata.